During a product demo, a risk analyst at an insurance company asks what happens if someone tells the coding assistant to do something harmful. The sales engineer replies that the assistant's instructions tell it to say no. Anthropic's "The enterprise guide to securing coding agents" (November 23, 2026) lists almost that exact reply as the weak answer to the question "Does the model refuse when it should?": "Our system prompt instructs the model to decline." The question matters, the guide says, because the model is the first check on a harmful request, making a bad action less likely. The good answer is refusal trained into the model's weights, with published rates. The analyst's follow-up is therefore specific: is refusal trained in, and where are the rates published?